**Putting a time limit on stuck sessions in a Claude Code self-hosted environment**

*Is there a maximum lifetime for sessions? I'm worried one will hang and sit on a runner indefinitely.*

The limit is off unless you set it. `--kill-session-after-min <n>` restricts a session to N minutes of wall-clock time, as a safety limit for stuck sessions, and its default of `0` disables it. The environment variable is `SELF_HOSTED_RUNNER_MAX_LIFETIME_MS`, in milliseconds:

```bash
--kill-session-after-min 120
SELF_HOSTED_RUNNER_MAX_LIFETIME_MS=7200000
```

On Claude Code v2.1.260 or later, the runner first releases a session that reaches the limit and terminates it only if it's still there after a grace window; earlier versions terminated it at the limit. The self-hosted runner executes Claude Code cloud sessions on your hosts and is in public beta on Team and Enterprise plans.